Priyanka runs a small company that sells a fleet-tracking service, and one of her customers wants to paste her remote MCP server's URL into Claude. She asks what her authorization server will actually see when Claude shows up asking for a token.

A server added by URL is a custom connector, and in that case Claude identifies itself to the authorization server in one of three ways. It can present the Client ID Metadata Document (CIMD) that Anthropic hosts for it. It can go through Dynamic Client Registration (DCR), the OAuth mechanism defined in RFC 7591. Or it can use an OAuth client ID that the customer registered with Priyanka's company beforehand and typed into the connector dialog. If her authorization server supports CIMD or DCR, the customer does not have to register a client with her before connecting.